A fashion label charges Claude costs to its collections through a `collection` tag on projects. When a developer re-pulls November 2026, some spending has slid from one collection to another, although nobody remembers editing a tag.

Claude usage and cost reports (beta, header `analytics-usage-cost-2026-08-24`) can calculate a past month's split by project again. A recalculation affects usage from before December 15, 2026 (UTC) that had no project when it occurred. Such usage can land in a project for the first time, switch to another project, or drop into the rows with no project. Once it moves, it carries the tag value that its new project had when the usage occurred, which is why this report shifted:

```
group_by[]=tags.claude_project[collection]
```

For months before the cutoff, the developer should fetch the report again instead of trusting a stored copy. Usage that had a project when it occurred doesn't move.